Tools and connectors in Claude are token-intensive, so managing them helps with both the available context window (the information Claude can work with in a single chat) and usage limits. Two steps apply. Users can turn off apps they've connected when a conversation doesn't need them, and they can ask Claude not to search the web when current information isn't needed.